Who determines the amount of thinking in a Claude request, the developer or the model? When it is set manually with `budget_tokens`, as on earlier Claude models, the mode is called extended thinking. When the model makes that judgment itself and the developer influences it through the effort parameter, as on Claude Mythos 5.2 or Claude Opus 5.6, the mode is called adaptive thinking.